**When PowerShell went off silently in Claude Code**

Denying Bash on Windows with Git Bash installed cost you the PowerShell tool without notice on Claude Code releases earlier than v2.1.287. Releases from v2.1.287 up to but not including v2.1.305 announced the loss on stderr at startup, interactive sessions included, whereas later interactive sessions keep it to the debug log. The notice reads "Denying Bash also turns off the PowerShell tool, so Claude has neither."